The Claude Security plugin for Claude Code, the in-session version of Anthropic's hosted Claude Security product for vulnerability detection and patching, includes data from the Common Weakness Enumeration (CWE). According to its third-party notices, the plugin maps CWE identifiers to entries of one particular CWE view, CWE-1003, which is named "Weaknesses for Simplified Mapping of Published Vulnerabilities". The plugin also carries the titles of those CWE-1003 entries.